With IDs from Anthropic in hand, their prefixes show which pod environment variable each belongs in for Claude API Workload Identity Federation (WIF) on Kubernetes. An `fdrl_...` rule ID goes in `ANTHROPIC_FEDERATION_RULE_ID`, and an `svac_...` ID in `ANTHROPIC_SERVICE_ACCOUNT_ID`. A `wrkspc_...` ID goes in `ANTHROPIC_WORKSPACE_ID`, which a rule spanning multiple workspaces makes mandatory. The organization's UUID belongs in `ANTHROPIC_ORGANIZATION_ID`. The location of the projected token, for example `/var/run/secrets/anthropic.com/token`, is the value of `ANTHROPIC_IDENTITY_TOKEN_FILE`.